A sheet-music arranging app is moving from direct Messages API calls to Claude Managed Agents (beta). Its old code let the arranging model consult a stronger one, with usage limits and cache settings, and the developer estimates the move as "rename one key."

The estimate misses two changes. On the Messages API, the advisor is a server tool, `advisor_20260301`, and its advice comes back in `advisor_tool_result` blocks. Managed Agents differs in configuration and in delivery.

- **Configuration:** the advisor becomes the `advisor` member of the agent's `multiagent` block, such as `{"type": "enabled", "model": "claude-opus-5-6"}`. It has no `max_uses`, `max_tokens` or `caching` field, so those settings are dropped. Advisor-side prompt caching is automatic.
- **Result handling:** no `advisor_tool_result` blocks arrive. The advice travels through thread events and reaches the primary thread as `agent.thread_message_received`.

Code that searched response blocks for the advice must be rewritten to read session events.